**Q: I assumed banks and insurers only use Claude as a research tool. Is that the picture Anthropic gives?**

Research is on Anthropic's list, but it is one item of several. According to the guide "Claude for the financial industry," financial services organizations are using Claude for research, deal work, analysis, claims, model reviews, reporting, and more. The closing "and more" means those six named kinds of work are not a complete inventory. Anthropic adds that most firms run more than one Claude product. Claude for chat and research is one of them, alongside others such as Claude Cowork for project-level work across files and apps.